**My dashboard polls context usage often and a rough figure is fine. Is there a way to check without the TypeScript Agent SDK firing off extra counting requests each time?**

Pass `{ detail: 'summary' }` to `getContextUsage()`. In this mode Claude Code builds its answer from the last response's usage and from local estimates, and it sends no token-count requests.

```typescript
// q is the Query object that query() returned
const usage = await q.getContextUsage({ detail: "summary" });
```

The trade-off is precision: the per-category numbers are approximate. The default mode, `'full'`, counts each category with token-counting API requests instead. You need Agent SDK v0.3.257 or later to use the `detail` argument.